On the Keycloak client for a self-hosted Claude Managed Agents deployment, the identity provider is mapped to the realm's issuer URL, such as `https://keycloak.example.com/realms/tickets`. One test of how the realm handles workload authorization grants swaps that value for another and has the test agent call a tool. The required outcome, read from the session's deployment log, is `invalid_grant` as the `answer`. The value being edited is the **Custom audience mapping**, found on the client's **Advanced** tab.